Hundreds of board-game rulebooks await consistency checks, and the publisher's developer plans to submit them in bulk, trim old history and let a fast model consult a stronger one.

The advisor tool (Claude API beta, header `advisor-tool-2026-03-01`), through which an executor model consults an advisor model, supports batch processing and reports `usage.iterations` per item.

Context editing, which does the trimming, needs care. `clear_tool_uses` is not fully compatible with advisor tool blocks. `clear_thinking` with a `keep` value other than `"all"` causes advisor-side cache misses, raising cost without affecting advice quality.

With thinking on and `clear_thinking` unconfigured, Opus models before Claude Opus 4.5, Sonnet models before Claude Sonnet 4.6 and Haiku models through Claude Haiku 4.5 default to `keep: {type: "thinking_turns", value: 1}`, which triggers those misses. Later Opus and Sonnet versions, Claude Haiku 5.5, and Claude Fable and Claude Mythos models keep all turns. Setting `keep: "all"` preserves the advisor cache.